Moving the review of Safety Cases to your own people is part of using customer-owned storage with Enterprise Frontier Safeguards (EFS), in beta on Claude Platform on AWS. Your bucket can be used only with Anthropic's review switched off. Accepting the EFS terms is the step that enables an Organization Admin to switch it off. The review in question is called Anthropic Human Review.